**Request A has already been accepted by the Claude API. Why can't request B, sent a moment later, read its prompt cache entry?**

Acceptance is too early. With prompt caching, the Claude API stores the processed prefix of a prompt, up to a `cache_control` breakpoint, so later requests can reuse it. While request A is still writing that entry, no other request can read it. The entry becomes available only after A's response begins streaming.

If B goes out in the gap between A being sent and A's first streamed token, B finds nothing to read and pays full price, even when the two prefixes are byte-identical. Use the first streamed token of A as your signal. You don't have to wait for A's response to finish.